**Some of our people picked a different model and effort level months ago. Does the org default override those choices, and can I verify that through the API?**

Two booleans in the `default_model` setting answer this, returned by the Compliance API's `GET /v1/compliance/organizations/{organization_id}/settings`. `enforced` tells you whether new conversations use the default model even for members who earlier chose another one. `effort_level_enforced` tells you whether the setting's `effort_level` applies to new conversations on the default model, even when the member had picked a different level.

Enforcement doesn't guarantee a uniform starting point. The model and effort level a member starts with can still depend on the product and on other settings.